**Reusing a budget scenario chart from Claude chat**

A budget scenario chart that Claude drew in chat can be reused in two ways. Hovering over the chart brings up options to copy it as an image, which fits a board deck. Alternatively, the user can ask Claude to turn the chart into an artifact, which can be pulled up live in a meeting to click through the scenarios while the board watches.